When general ledger (GL) balances need checking against a subledger, a bank or a third party, and the reconciling items need to be identified, the command to run in Anthropic's Finance & Accounting plugin is `/reconciliation`. A different need is drafting the entries themselves, whether for accruals, fixed assets, prepaids, payroll or revenue. Those come with proper debits/credits and supporting detail from the plugin's `/journal-entry` command.